`claude-sonnet-4-5` and `claude-opus-4-8` both figured in new Claude API errors on November 30, 2026, for different reasons. Claude Sonnet 4.5 was retired, so every request to `claude-sonnet-4-5` or `claude-sonnet-4-5-20250929` failed, and Claude Sonnet 5.5 was the recommended upgrade. Claude Opus 4.8 stayed available, and only requests with `speed: "fast"` began to fail. The Sonnet 4.5 date applied to the Claude API; Model deprecations lists the dates for other platforms.